Managed Agents on Claude Platform offers no developer-set thinking budget. The `budget_tokens` field of extended thinking is available on the Messages API alone. On Claude 4.5 models, Managed Agents turns on manual thinking by itself with a fixed budget that can't be changed, and on newer models it uses adaptive thinking. The control that Managed Agents does give a developer is effort, which is set on the agent's model.